Knowing the Google Cloud model list for classifier refusals also settles the question for one Microsoft platform. Classifier refusals are Messages API responses that keep HTTP status 200 but bring no answer, or part of one, because a safety check declined the request. On Google Cloud they are available for Claude Fable 5.2, 5.1 and 5, Claude Mythos 5.2, 5.1 and 5, Claude Opus 5.6, 5.5 and 5, Claude Sonnet 5.6 and 5.5, and Claude Haiku 5.5. The identical twelve hold for Microsoft Foundry (hosted on Anthropic), though not for the version hosted on Azure.